A tool call awaiting a person's approval in Claude Managed Agents does not have to hold up anything except itself. Likewise, a call that is still running need not stop the agent from making progress or responding to an incoming message. This behavior can add cost, and a developer is able to switch it off. The feature that provides it is called async tools.